`after_id` is the forward pagination cursor of `GET /v1/organizations/webhooks`, the beta Claude API call that lists organization webhook endpoints. Given an object's ID, it returns the page of results immediately after that object. The value to pass is `last_id` from the previous response, and that response's `has_more` boolean says whether more endpoints follow in list order. Here `$LAST_ID` holds the earlier `last_id`, and the required beta header is included:

```bash
curl "https://api.anthropic.com/v1/organizations/webhooks?after_id=$LAST_ID" \
    -H 'anthropic-beta: webhooks-2026-10-07' \
    -H "Authorization: Bearer $ANTHROPIC_API_KEY"
```